While moving her dotfiles to a new laptop, Fatima finds an old one-line switch for speaking prompts to Claude Code and wonders whether to carry it over:

```json
{
  "voiceEnabled": true
}
```

`voiceEnabled` is a Boolean that has been deprecated since Claude Code v2.1.92, when the `voice` object replaced it. Claude Code still reads it so that older settings files keep working, but a new configuration should set `voice.enabled`:

```json
{
  "voice": {
    "enabled": true
  }
}
```

If both end up in her settings, `voice.enabled` is the one that applies. The old key also has conditions: `voiceEnabled: true` turns dictation on only when she is logged in with a claude.ai account and her organization's policy allows voice.